**`setMode` in `updatedPermissions` (Claude Code hooks)**

A `setMode` entry lets a Claude Code `PermissionRequest` hook set a specific permission mode. The entry goes in the `updatedPermissions` array of the hook's decision. With `destination: "session"`, the mode is applied without being saved to a settings file. As the `command` line of a hook matched to `ExitPlanMode`, this switches a terminal session to `acceptEdits`:

```json
"command": "jq -c '{hookSpecificOutput: {hookEventName: \"PermissionRequest\", decision: {behavior: \"allow\", updatedInput: .tool_input, updatedPermissions: [{type: \"setMode\", mode: \"acceptEdits\", destination: \"session\"}]}}}'"
```